Putting off a question from a background MCP task is possible in Claude Code 2.1.325 without the server receiving anything. The question remains listed in `/tasks`, and Claude, which now learns when a task is waiting on the user's answer, can direct the user there. The key that postpones the question is Esc, whose meaning became "answer later" in that version.